Priya is building a small web dashboard for an agent session on Claude Managed Agents. She wants it to show what has happened, let a user pass something into the session, and follow new activity as a stream. She needs to know which calls cover those three jobs.

The beta session Events API in Claude Managed Agents has exactly three endpoints, all scoped to one session by its `session_id`:

```
GET  /v1/sessions/{session_id}/events         List Events
POST /v1/sessions/{session_id}/events         Send Events
GET  /v1/sessions/{session_id}/events/stream  Stream Events
```

List Events and Send Events share the same path and differ only by HTTP method: `GET` lists, `POST` sends. Stream Events is also a `GET`, but its path adds `/stream` at the end. Priya wires her history view to List Events, her input box to Send Events, and her streaming view to Stream Events.